**Q: I spend ages polishing my wording before asking Claude to help me learn something. Is phrasing what makes the difference?**

Your starting point matters more than perfect phrasing. Claude Opus 5.5 tries to understand how your knowledge is structured before changing it, so open by describing where your understanding is solid. The clearer that description, the sooner Claude finds the break. Compare "I don't understand statistics" with "I understand basic probability but I can't follow base rate arguments." The second gives Claude a sharper place to begin because it marks the boundary between what clicks for you and what doesn't, and the misconception usually sits in that gap.